A design system's page in Claude is where a team reviews and edits its recorded brand decisions, such as colors, type and components. Five things can be edited right on the page: the overview text, token values, notes, fonts and assets. Values, overview text and notes save as you go. Bigger changes work differently. Adding a theme or changing a component's code is done by asking Claude in the conversation beside the page. Design systems are in beta on Pro, Max, Ultra, Team and Enterprise plans and are not available on the Free plan.